Moving from triage to a Privacy Impact Assessment (PIA) does not require a separate command if the user accepts an offer to continue. Claude is then instructed to load `pia-generation` within the same conversation, carrying over the activity description and any triggers found so far. A user who declines keeps the triage result and can run `/privacy-legal:pia-generation [activity]` later. The offer is mandatory after every PIA REQUIRED or DPIA MANDATORY (data protection impact assessment) classification from the use-case-triage skill of the privacy-legal plugin, in Anthropic's claude-for-legal repository.